A bike-share support chat swaps instructions at night, adds a tool after login, and rewrites its greeting. The developer wants to keep those product behaviors, repair how they're implemented, and have numbers showing that each repair helped.

All three alter the prefix: the `system` prompt, `tools` and earlier messages that preserved thinking on the Claude Messages API requires unchanged for a `thinking` block to stay valid. In Claude Code, the `claude-api` skill handles the repair:

```text
/claude-api preserved-thinking-migration
```

Its Fix step replaces each edit with the matching pattern from "Change tools or instructions without failing the prefix check" and measures again after each one. The Report step then summarizes every cause, the change made for it, and the counts before and after.

Measuring relies on replays, which are real requests billed at the model's normal rates. The skill states the cost and asks for approval.